The history kept by a wedding-venue research agent is lopsided. It stores only the text parts of Claude's replies, and it adds a separate message for every browser action that finishes.

A manual loop for the browser toolset, in beta in Anthropic's Python and TypeScript SDKs, adds two messages for a turn with browser calls. The first is an `assistant` message holding the whole of `response.content`, including the `tool_use` blocks. The second is one `user` message whose `content` is the list of that turn's `tool_result` blocks:

```typescript
messages.push({ role: "assistant", content: response.content });
// fill results with one tool_result per browser call
messages.push({ role: "user", content: results });
```

`results` covers the calls that the driver executed through `toolResult` as well as those skipped after an earlier failure. If Claude asked for four actions and the second failed, the single `user` message contains four blocks. Python appends the same two shapes with `messages.append(...)`.